Nothing is broken in the genealogy startup's agent, which transcribes records in a desktop family tree program using Claude Opus 4.8 and the `computer_20251124` version of the computer use tool. The founder wants to switch to Claude Opus 5.6 by editing the model name, and asks whether anything else must change.

It must. An integration built on `computer_20251124` or `computer_20250124`, both in beta, keeps working without changes on the models listed for its version, and Claude Opus 4.8 is listed for `computer_20251124`. Claude Opus 5.6 accepts the `computer_toolset_20260801` toolset but not that version, so the upgrade has to come before the model switch.

The migration changes should be made together. They include removing the beta header, rewriting the `tools` entry, handling every `tool_use` block in a turn, adding `"toolset_name": "computer"` to results and resizing screenshots in the application.